A textile mill's developer changed a plugin's title in its manifest and pushed to Git, yet the company's plugin inventory still shows different wording from the manifest.

The place to look is `marketplace.json`, the file that lists a marketplace's plugins. In the Plugins API (Claude Enterprise organizations only), three fields come from the served version's declared values:

| API field | Declared value |
| --- | --- |
| `display_name` | `displayName` |
| `description` | `description` |
| `manifest_version` | `version` |

Each is `null` when none is declared. A plugin synchronized from Git also has an entry in `marketplace.json`. That entry sets the plugin's `name` and can set the three values above, so the API's fields can differ from the plugin's own `plugin.json`. If the entry carries its own `displayName`, that explains the mismatch. The inventory page also needs a fallback, such as `name`, when `display_name` is `null`.